Developers adopting memory, multiagent orchestration, or Outcomes in Claude Managed Agents (Anthropic's managed harness for autonomous agents) found all three launched under one shared beta header. Multiagent orchestration and Outcomes reached beta on May 6, 2026, about two weeks after memory did so on April 23, 2026. The header in each case was the standard one for the product, `managed-agents-2026-04-01`.